An event producer wants each panelist in a separate window, a sponsor logo over the video and a small inset of the host. Her Windows developer says it can be done and warns that it comes with work. She asks what that work is.

The Zoom Meeting SDK (Windows) skill in the partner-built Zoom plugin of anthropics/knowledge-work-plugins covers this under the self-rendered approach, where `IZoomSDKRenderer` supplies raw YUV420 frames. It enables custom video processing (filters, watermarks, overlays, effects), separate windows per participant, picture-in-picture, recording or streaming with effects applied, and any layout.

These options exist because the app holds the pixels, which also explains the costs. The app must write all rendering code, convert YUV420 to RGB or BGRA for display, and manage frame buffers and timing. CPU usage is higher if the rendering is not GPU-accelerated.